A planner who works with multigenerational families wants a document he can hand to a client that shows where the family stands in life and who is connected to whom, including the adult children named on accounts whom he has never met.

The `client-journey` skill in the Zocks Advisor Intelligence plugin, listed in the Claude marketplace, builds that kind of dossier. It produces a client-ready Client Journey for one household. Among its contents are a five-stage lifecycle timeline that marks where the family sits today and a relationship tree that includes beneficiaries never met. The skill handles a single household, so he chooses the family the dossier is for.

Like the six other skills in the plugin, `client-journey` is built exclusively on Zocks' structured meeting intelligence and refuses to run unless the Zocks MCP connection between Claude and Zocks is present.